Two deployments, not one, turned out to be the answer for a radio station's show-prep tool on Microsoft Foundry. Producers wanted rapid one-liners during live segments, and they wanted a research chat on Claude Fable 5.1 that digs deeper only on selected turns.

Foundry has two hosting options, Hosted on Azure and Hosted on Anthropic, and the choice decides some features. The rapid replies call for fast mode on Claude Opus 5.5, which Foundry hosts on Azure only, as a separate deployment named `claude-opus-5-5-fast`.

The research chat calls for per-message `effort`, set in a system message's `output_config` under beta `mid-conversation-output-config-2026-07-01`. With Claude Opus 5.6 and the Fable and Mythos models, it works only on Hosted on Anthropic deployments. Foundry's other supported models (Claude Opus 5, Opus 5.5, Sonnet 5.5, Sonnet 5.6 and Haiku 5.5) have no such hosting limit.